The Data retention page of a workspace, at https://platform.claude.com/data-controls/retention, is where an organization with a Legacy Zero Data Retention (ZDR) arrangement attaches its own encryption key for Enterprise Frontier Safeguards (EFS, beta) on Claude Platform on AWS. The key has to be created and registered before it can be attached. Using a customer-managed key is optional, and attaching one is permanent.